**Interface spec: an internal form for editing Claude Tag channels**

This form lets administrators edit a Slack channel's settings through the Claude Tag API, which is a beta (header `experimental-claude-tag-2026-10-21`) for Claude Enterprise organizations only. It should avoid offering choices that the API will refuse.

**Reply mode selector (`reply_mode`)**

The selector lists `automatic`, `mention_only`, `always_awake` and `thread`. The `thread` mode starts a session in a thread under each new top-level message from a workspace member, although some messages don't start one. Disable it for:

- a code channel, that is, one started from another channel;
- a channel shared with another organization or across workspaces;
- a channel where Claude has never been used, including one that the form's own request sets up.

Hide `thread` everywhere if the organization doesn't have it.

Some channels can't store a reply mode of any kind, and a channel stored under an Enterprise Grid's ID can be one of them. Saving a non-`null` mode to such a channel returns `400`. The form's message should send the administrator to Slack, because these channels keep the mode that people choose there.

**Environment selector (`environment_id`)**

This field says where sessions run. Offer active environments (`env_`) and the self-hosted runner pools (`ccpool_`) that every member may use, since the API allows putting a channel or workspace on those pools.

Leave out restricted pools, which only some members may use. The API can't move a channel or workspace onto one or off one. If the channel is on a restricted pool now, lock the selector: switching it, even to a pool open to everyone, returns `400` with `runner_pool_restricted`. Show this text beside the locked field: "An organization owner moves channels onto or off this pool in claude.ai."